**Keeping administrator files when the SSH settings folder is replaced**

Administrators sometimes store their own files beside `settings.json` in `/etc/claude-desktop-ssh` on a Claude Desktop SSH host. When that folder has to be replaced, nothing should be copied out of it, since an account other than the intended one may have been able to alter its contents. Use the separate copies that the administrators hold. As root, and ahead of the folder swap, place those copies in `/etc/claude-desktop-ssh.new`.